To get a reply from `claude-opus-5-5` through Google managed access on Google Cloud, a shell user needs a project ID in `ANTHROPIC_VERTEX_PROJECT_ID` and gcloud application-default credentials. The version `2026-10-21` goes into the payload, the model stays in the path, and curl gets `--max-time 600`. The resulting `:rawPredict` command is:

```bash
curl https://aiplatform.googleapis.com/v1/projects/$ANTHROPIC_VERTEX_PROJECT_ID/locations/global/publishers/anthropic/models/claude-opus-5-5:rawPredict \
    -H 'Content-Type: application/json' \
    -H "Authorization: Bearer $(gcloud auth application-default print-access-token)" \
    --max-time 600 \
    -d '{
          "anthropic_version": "2026-10-21",
          "max_tokens": 1024,
          "messages": [{"content": "Hello, world", "role": "user"}]
        }'
```